**A valid `new_tab` result in the browser use tool**

`new_tab` is one of four tab-management members of `browser_toolset_20260801`, with `switch_tab`, `close_tab`, and `list_tabs`. On success, each returns `content` consisting of exactly one `browser_state` block, from which the Claude API renders the result. `new_tab` additionally needs exactly one `tab_opened` entry matching the active tab. Other shapes return `invalid_request_error`.

```json
{
  "type": "tool_result",
  "tool_use_id": "toolu_01EgTXj1FjE2FCTt2zNFWLao",
  "toolset_name": "browser",
  "content": [
    {
      "type": "browser_state",
      "tabs": [
        { "tab_id": "tab-1", "title": "Documentation", "url": "https://example.com/docs" },
        { "tab_id": "tab-2", "title": "Pricing", "url": "https://example.com/pricing", "active": true }
      ],
      "state_changes": [{ "type": "tab_opened", "tab_id": "tab-2" }]
    }
  ]
}
```